**I've been drafting a thorough multi-page write-up of how I use Claude Code. More detail should convince more people, right?**

Usually it works the other way. The Claude Code champion kit, which Anthropic wrote for engineers who help colleagues adopt the tool, observes that a long write-up tends to get saved for later and then forgotten, while a short post with a screenshot tends to get copied and tried. It recommends a screenshot with a single line of context, or a brief before-and-after description. A useful test is whether someone scrolling past would still absorb the point. Two sentences saying that @-mentioning a directory works, and what it turned up in your repository, is about the right length.